**A version value that gateways must pass along for the Claude Office add-ins**

Claude for M365 may lose functionality, or stop working, if an organization's LLM gateway strips the version value from its requests. The location of that value depends on the API format chosen in the add-in manifest. On Bedrock-format and Vertex-format gateways, the SDK writes it into the request body as `anthropic_version`, with an underscore, and the gateway has to leave that field intact. On Anthropic-format gateways, it travels as a request header that has to be forwarded to the upstream provider, under the hyphenated name `anthropic-version`.